**What a host learns about each listed skill**

For each Agent Skill that a Model Context Protocol server enumerates, the host application receives three things, none of them optional. It learns where the skill's main `SKILL.md` instruction file lives, what that file's YAML header says (copied verbatim and rendered as JSON), and which files make up the skill. SEP-2640, the Skills Extension proposal dated 2026-04-23 and kept as a Final historical record, names these `uri`, `frontmatter` and `resources` in a `skills/list` entry:

```json
{
  "uri": "skill://git-workflow/SKILL.md",
  "frontmatter": {
    "name": "git-workflow",
    "description": "Follow this team's Git conventions for branching and commits"
  },
  "resources": [
    {
      "uri": "skill://git-workflow/SKILL.md",
      "digest": "sha256:a1b2c3d4...",
      "size": 2314
    }
  ]
}
```